**Q: My understanding is that Claude Code's telemetry mod leaves entries meant for our operator's collector alone, even from a non-official plugin. Have I got that right?**

Yes. In Claude Code's built-in `telemetry` mod, an entry names where it goes with a field called `to`. The default is `anthropic`, and those entries are the ones this mod handles itself as first-party rows. An entry whose `to` is `collector`, meaning the telemetry collector an operator configured, is passed on beneath the mod untouched, whoever the caller is. The refusal that applies to other installed plugins' first-party rows and marks therefore does not stop a `collector` entry. The `to` field only routes the entry and is never part of a row.